**We'd like to switch our PDF intake from an Opus model to a Haiku one. I always thought reading PDFs was Opus-only, though.**

PDF processing isn't tied to one model family: all active Claude models support it. Both `claude-haiku-5-5` and `claude-haiku-4-5-20251001` are among the supported models, alongside `claude-fable-5-2`, `claude-mythos-5-2`, `claude-opus-5-6`, `claude-sonnet-5-6`, `claude-opus-4-5-20251101`, and others.

The condition to watch in an intake pipeline concerns the files. Any standard PDF works, provided that it has no password and no encryption. Screen incoming documents for those two things whichever model you choose.